A platform engineer named Tomás is writing a form that lets team leads adjust their Workspace. He wonders whether each save has to include a value for every setting, since most leads only want to change a label.

With the Claude API's Update Workspace endpoint (`POST /v1/organizations/workspaces/{workspace_id}`, part of the beta organization API), no body parameter is required. There are seven of them, all optional: `data_residency`, `display_color`, `external_key_id`, `inference_data_privacy`, `name`, `tags` and `user_profile_id`. A request that renames a Workspace can therefore carry a single field:

```json
{
  "name": "Support Automation"
}
```

Tomás should treat two of the seven with extra care in his form. An `external_key_id` cannot be detached or replaced once attached, and a `user_profile_id` cannot be replaced or removed once set.